**Printing an agent's text live and knowing when to stop**

A command-line tool that prints an agent's words as they arrive needs live updates and a stopping point. Claude Managed Agents (beta) supplies both through streamed events. In the Python SDK, open the stream, send the user message after it opens, and then read the events:

```python
with client.beta.sessions.events.stream(session.id) as stream:
    client.beta.sessions.events.send(
        session.id,
        events=[
            {
                "type": "user.message",
                "content": [{"type": "text", "text": "Write a hello world script"}],
            },
        ],
    )

    for event in stream:
        match event.type:
            case "agent.message":
                for block in event.content:
                    if block.type == "text":
                        print(block.text, end="")
            case "session.status_idle":
                break
```

The event that marks the agent having no remaining work is `session.status_idle`.